**My understanding is that webhooks are faster but take more work than polling. Is that fair?**

Yes, that matches the trade-off in Anthropic's article "How to integrate APIs seamlessly" (October 27, 2025). Webhooks, where the provider sends events to your system, give immediate updates. They also require three pieces of work: webhook validation, idempotency handling (so that a repeated delivery doesn't take effect twice) and retry logic for failed deliveries. Polling, where your client asks the API for changes repeatedly, is simpler to implement. Its costs are a higher number of API calls and added latency.